**User events start the sandbox and the agent loop**

User events are the user turns that an application sends to a session in Claude Managed Agents (beta). Sending one makes the platform provision a sandbox, built as the environment configuration specifies. The agent loop follows, with Claude deciding from the message which tools to use. In the Python SDK, where `client` is an `Anthropic()` client and `session` already exists, the call looks like this:

```python
client.beta.sessions.events.send(
    session.id,
    events=[
        {
            "type": "user.message",
            "content": [
                {"type": "text", "text": "Write a script that prints today's date"},
            ],
        },
    ],
)
```